**Q: Component View is just Client View in a smaller box, so anything the full-page Zoom meeting UI can do, the embedded one can do too. Correct?**

That assumption is not safe. The Zoom Meeting SDK for Web offers Client View as a full-page UI and Component View as a UI embedded in a container element. The Component View skill in the partner-built Zoom plugin states that Component View supports core meeting functionality, and that some features from Client View may not be available. Its list of supported features includes audio/video, screen share, chat, breakout rooms and cloud recording, among others. For a feature that Component View lacks, the skill says to contact Zoom Developer Support to request additional features.